Suppose an MCP server behind an MCP tunnel is a Claude connector at `https://docs.abc123.tunnel.anthropic.com/mcp`. An `issuer` on `auth.example.com` or `auth.example.corp` gets the sign-in refused whatever host `token_endpoint` uses. So does a tunnel `issuer` paired with a `token_endpoint` on `auth.example.com`, or a pair on a different tunnel such as `xyz789.tunnel.anthropic.com`. Two pairings succeed, because they stay on the tunnel domain `abc123.tunnel.anthropic.com`: both values on `auth.abc123.tunnel.anthropic.com`, or both on `docs.abc123.tunnel.anthropic.com`. These outcomes describe Enterprise Managed Auth (auto-connect), which connects users on Claude Team and Enterprise plans without a consent screen.